# Design note: an effort policy for a Claude Code team

**Goal.** Give developers a sensible starting effort level in Claude Code and keep token spend under a ceiling. The effort level governs how much Claude reasons before responding.

**Default.** We put this in managed settings:

```json
{
  "effortLevel": "medium"
}
```

The key accepts `low`, `medium`, `high` or `xhigh` and covers models without a per-model level in `modelSettings`. Neither key takes `max`, and ultracode, which is a Claude Code setting rather than a model effort level, is switched through its own `ultracode` key.

**Why a default is not a limit.** A managed `effortLevel` is applied at the settings step of the effort resolution order. `/effort` and `--effort` come earlier in that order, so any developer can still choose another level. To hold users at or below a level, we set `maxEffortLevel`.

**Where to place the ceiling.** We keep it below `max` for now. That level targets hard problems that Claude works through unattended, such as finding security vulnerabilities, but it is prone to overthinking and may show diminishing returns. We will test it before any broad adoption.

**Skills and subagents.** An `effort` field in the frontmatter of a skill or subagent markdown file overrides the level that a user launches with, saves or picks, for as long as that skill or subagent runs. It yields to `CLAUDE_CODE_EFFORT_LEVEL` when that variable is set, and it cannot exceed `maxEffortLevel` or an organization effort cap.

**The `ultrathink` keyword.** This prompt keyword requests deeper reasoning for one turn. Anyone who wants it off, in-context instruction included, sets `CLAUDE_CODE_DISABLE_ULTRATHINK` to `1` in the shell or a settings file, on Claude Code v2.1.316 or later.